**Is "memory stores" a standalone product with its own API, and how mature is it? I'm filling in an architecture doc.**

Write it down under Managed Agents. On each platform that supports memory stores, the Managed Agents API is the one that provides them. Those platforms are the Claude API, Amazon Bedrock, Claude Platform on AWS, and Claude Models on Google Cloud (Anthropic managed).

For maturity, put beta. That status holds on every model, from `claude-sonnet-4-6` to `claude-fable-5-2`, with no model past it. A memory store gives an agent persistent memory across sessions, and in the Python SDK it is managed like this:

```python
for memory_store in client.beta.memory_stores.list(include_archived=True):
    print(memory_store.id, memory_store.name, memory_store.archived_at)
```

The required beta header is `managed-agents-2026-04-01` on Amazon Bedrock and `agent-memory-2026-07-22` on the other three platforms.